**`initial_events` on `sessions.create` (Claude Managed Agents)**

`initial_events` is a parameter of `sessions.create` in the Claude Managed Agents API. Supplying it seeds the new session with events, so the session begins working in the very call that creates it. The parameter rides the standard `managed-agents-2026-04-01` beta header, and Python code that uses it through the Anthropic SDK needs `anthropic>=0.118.0`.